**Q: I pushed `disableAutoUpdates` and a few Claude Desktop installs moved to a newer version anyway. What did I miss?**

An update that was already downloaded can still install after the hold arrives. Have each user restart Claude Desktop once after the hold reaches the device, and then prepare your SSH hosts, with the preinstalled remote server and Claude Code, for the version that runs after that restart.

Two kinds of installation need an additional hold. On Linux devices, also hold updates from apt. For the Microsoft Store package, hold updates in the Store. A device that updates before a host has programs that it accepts can't connect to that host.